**Can my Claude IP allowlist hold 5,000 ranges?**

`ip_ranges` has `maxItems: 5000`, so I read that as the capacity. And is there a limit on how wide a CIDR block can be?

**Answer:** The 5000 figure limits the array in the request, and the list has a lower ceiling. A call to the Claude API's beta Replace IP Allowlist endpoint (`POST /v1/organizations/ip_allowlist`) cannot grow the list past 1,000 ranges; trying returns 400 `ip_allowlist_too_many_ranges`.

Width is capped too. A range that the request adds can be no broader than `/8` in IPv4 or `/32` in IPv6. Anything wider, such as an IPv4 `/7`, fails with 400 `ip_allowlist_range_too_broad`.